Interleaved thinking is eligible for both HIPAA readiness and zero data retention. The feature lets Claude reason between tool calls, so that an agent adapts its plan to what each tool returns. The two statuses are not identical: HIPAA is simply eligible, while zero data retention is eligible with restrictions that apply to Covered Models. The endpoint to which this data handling applies is `/v1/messages`.